**Q: Does the button on my connector's login have to say "Sign in with Claude", or is other wording OK?**

That phrase is one of six you can choose from when your MCP connector offers signing in with Claude (in beta):

* Sign in with Claude
* Sign up with Claude
* Continue with Claude
* Log in with Claude
* Link your Claude account
* Link your Claude identity

The list covers both places where your authorization server can show the button. One is the login page, where the button is required. The other is the optional page for requests with `idp_hint=claude`, the parameter Claude sends when someone chooses to sign in with Claude. Any of the six phrases works on either button.